Hana's deployment bot, written with the Python Agent SDK, posts a chat line when a background shell script ends. She wants it to say "finished in 42 seconds", and she currently times scripts with her own stopwatch dictionary.

The Claude Code CLI can supply the time itself. When a background shell command ends, the SDK emits a `TaskNotificationMessage`, and the milliseconds the command ran are in that message's `data` dict, read with `message.data.get("duration_ms")`. This requires Claude Code v2.1.334 or later. The CLI omits the key for a command it couldn't time, such as one that failed to start, so Hana handles a `None` result.

```python
if isinstance(message, TaskNotificationMessage):
    ms = message.data.get("duration_ms")
    if ms is None:
        print("duration unavailable")
    else:
        print(f"finished in {ms / 1000:.0f} seconds")
```